**Decision guide: which financials belong in an S&P Global Sales/BD tear sheet**

The Sales / Business Development (BD) tear sheet is one audience type of the tear-sheet skill in the partner-built S&P Global plugin, specified in `plugins/partner-built/spglobal/skills/tear-sheet/references/sales-bd.md` of anthropics/financial-services. It briefs a sales or BD team for a client meeting on the prospect's business, its leadership's public priorities, and ways to link the seller's offering to its needs. These questions settle the contents of its Financial Snapshot.

**Does the figure answer one of the rep's three questions?** A rep needs to know how big the company is, whether it is growing, and whether it is healthy. One compact table, three rows at most, carries the answers:

| Metric | FY[prior year] | FY[latest] | YoY Change |
|---|---|---|---|
| Revenue | | | +X% |
| Gross Margin % | | | +X.Xpp |
| Employees | | | |

**Is it EBITDA, an EV multiple, a balance sheet item or net income?** Leave it out of the table.

**Which profitability measure goes in?** Choose gross margin. The reference holds that it is the right single metric for a sales audience because "how much they keep after direct costs" is intuitive and indicates business health to someone without finance literacy.

**Is the company private?** Revenue and employees alone may fill the table, and the reference considers those two data points enough for a sales meeting.

**Does the rep want more depth?** The rep can request the equity research version of the tear sheet.

**Is the page running out of room?** Cut from the bottom of the priority-ordered list of parts. The Financial Snapshot ranks fourth, after Company Header, Company Overview, and Strategic Priorities & Management Commentary.